**I want my CI/CD pipeline to call Claude. What am I exposing if I give the platform my API key, and where should the key go?**

When you upload a Claude API key to a third-party tool or platform, you are giving the developer of that tool access to your Claude Console account. This applies to CI/CD platforms, web-based IDEs and cloud providers alike. The test is reputation: a provider whose reputation you don't trust shouldn't be trusted with your key.

If you do trust the provider, always add the Claude API key as an encrypted secret. Never write it directly into your code or your configuration files, and that includes the configuration for your pipeline.